The Compliance API affects whether requests have Transcripts in a workspace on Enterprise Frontier Safeguards (beta) with Claude Models on Google Cloud (Anthropic managed). A request sent while it's off might not have a Transcript, even after you turn the API on. Before sending requests, find the **Compliance API** toggle on the Claude Console's Compliance page at platform.claude.com/data-controls/compliance, check that it's on, and keep it on.